**MCP connector submission**

An MCP connector is one of the two submission kinds in Anthropic's directory, alongside the plugin bundle. It represents a single remote MCP server that people connect to in order to reach the developer's app or data. The developer supplies the server's URL, and no repository is needed. Once listed, it appears as a connector that people connect to from the directory inside Claude.